The Compliance API and Anthropic's analytics APIs (the Claude Enterprise Analytics API and the Claude Code Analytics API) are two distinct API families. They answer different questions: the analytics APIs report aggregated usage and cost, while the Compliance API returns per-event records. The families also use different keys and are provisioned separately.